Common hand flaws in an edited image can be fixed without a major prompt rewrite. An extra hand or sixth finger calls for the clause "exactly five fingers per hand, no extra digits, anatomically correct hands and wrists." A prop that floats calls for contact verbs like "palm wrapped around the heel, fingers gripping the toe". A severed wrist on a held object calls for "both hands cradling the X". These tweaks come from the QuickDesign skill in anthropics/claude-plugins-community, which claims Nano Banana (its example plan uses `nano-banana-2`) renders two-hand grips far more reliably than a partially occluded single hand.